Each advancement in Anthropic's models has the potential to unlock more capabilities, which is the reason Intuit gave for being "incredibly excited" about the Claude models current at the time of Anthropic's case study and about future developments. The person speaking for the company behind TurboTax was its Vice President of AI, Nhung Ho.